`usage.cache_read_input_tokens` is the only signal of a prompt cache miss on the Claude API when cache diagnostics is not in use. On a miss, the value falls to zero. That tells you the cache was not read, but it carries no indication of what changed in the request. Cache diagnostics, the feature that compares consecutive requests and reports where they diverged, exists to supply that missing detail.